The Microsoft 365 connector gives Claude the ability to read several kinds of files. These include Microsoft Office files from Word, Excel, and PowerPoint, and the older `.doc`, `.xls`, and `.ppt` formats are covered too. PDFs are readable, as are plain text files such as `.txt`, `.csv`, and `.json`. Claude reads them in your OneDrive, and it also reads them in SharePoint when you connect a work or school account. OneNote isn't supported.